**Q: I send one request to the Claude API, get an answer back, and that's it. How do people get Claude to finish a whole multi-step job?**

One Claude API call gives you one response, so a single request can't automate a workflow. To automate one, Claude has to act, look at the result, decide what comes next and keep going. That repeating pattern is what people mean by an agentic workflow.

In practice, you put the API call inside a loop. You send Claude the task along with tools that you define, your code runs whichever tool Claude asks for, and you send the result back so Claude can choose its next step. The loop continues until Claude has a final answer.